**Environments, sessions, vaults and memory stores: shared method set**

`client.beta.environments`, `client.beta.sessions`, `client.beta.vaults` and `client.beta.memory_stores` are four Claude Managed Agents (beta) resources with the same six methods in Python and TypeScript: `create`, `retrieve`, `update`, `list`, `delete` and `archive`. The Go SDK names them `New`, `Get`, `Update`, `List`, `Delete` and `Archive`, on `Environments`, `Sessions`, `Vaults` and `MemoryStores`.

```
Python / TypeScript
client.beta.environments.create / retrieve / update / list / delete / archive

Go
client.Beta.Environments.New / Get / Update / List / Delete / Archive
```